**Does Anthropic's retail guide cover the people side too, like training staff and getting teams to adopt the tools? I believe it does.**

Yes. Anthropic's "The enterprise AI transformation guide for retail" says readers will come to understand what it calls proven approaches for three things: managing change, AI upskilling (building employees' AI skills), and driving adoption across diverse teams. It also aims to show how to structure pilots so that they demonstrate value quickly while building organizational capability at the same time. Both aims appear in the foreword's list of what a reader should take away.